Integration depth × geographic reach is one common way to set the axes of a 2x2 matrix (a four-quadrant grid) for technology and SaaS companies, and product breadth × customer segment is another. Both pairings come from the Technology/SaaS line of the "Frameworks Reference", the `references/frameworks.md` file used by the competitive-analysis skill of the Market Researcher agent plugin in Anthropic's anthropics/financial-services repository on GitHub.